**Q: Our calendar isn't hooked up to Claude yet and we don't record calls. My understanding is that call prep in the Common Room plugin still works. Is that right?**

That's right, because both of those connectors are optional in the Common Room plugin. A calendar connector enables automatic meeting lookup in the `call-prep` and `weekly-prep-brief` skills. When no calendar is connected, both skills ask you for the meeting details instead.

The second optional piece is a conversation intelligence connector, which supplies Zoom or Gong transcripts so that `call-prep` can log calls. Without one, the skill asks for your notes. What the plugin does require is the Common Room MCP server (`mcp.commonroom.io/mcp`), connected and authenticated, since it is the primary data source.